**Q: To create the agent and environment for the claude-quickstarts `openshell-policy/` demo, `ant apply .` from that folder is fine, yes?**

It isn't. A plain `ant apply .` would mistake the skill files under `sandbox/` for skill resources. Use the make target:

```
make apply ANT_FLAGS=--yes
```

It names only `agents` and `environments`, then maps the worker environment to the demo's `hello` policy profile. The demos' CLAUDE.md runbook has Claude pass `--yes` because Claude has no terminal for the confirmation prompt. The environment key is a separate step that you do yourself: mint it in the Console and put it in `openshell-policy/.env`. The same runbook tells Claude never to echo that key.